The checkout page of a ticket-selling website slows down on a Friday evening. Omar, the site reliability engineer, has four browser tabs open for logs, graphs, paging and error reports, and he wishes his AI agent could look into the same systems.

The GitHub repository anthropics/claude-tag-plugins offers @claude (Claude Tag) a plugin for each of four monitoring and incident services:

- **datadog**: logs, metrics, monitors, dashboards, SLOs, events, traces and incidents.
- **grafana**: dashboards, datasource queries, alerting, annotations and folders.
- **pagerduty**: incidents, who's on-call, schedules, escalation policies and services.
- **sentry**: issues, events, projects, releases and stats.

Omar adds the marketplace and then installs the ones his company runs, one command per service. For Datadog:

```bash
claude plugin marketplace add anthropics/claude-tag-plugins
claude plugin install datadog@claude-tag-plugins
```